Does the amount that limited a customer's usage of your app follow them into a different Claude organization? It doesn't. If organization A had a limit for your app and the customer relinks through organization B, A's limit isn't transferred to B, so don't assume the old figure still holds. The limit in question is the spend cap, and this rule applies to organization moves in Linked billing, which belongs to the Claude Platform OAuth beta.